A data engineer on a two-person team is about to spend days building an elaborate measurement setup for a slow nightly job. She can't yet tell whether the fault lies in the logic, the design, or a setting.

Anthropic's article "Optimize code performance quickly" (October 6, 2025) advises a quicker first move: start with Claude.ai to determine whether a performance issue is algorithmic, structural, or configuration-related before setting up complex profiling environments. Claude.ai is a free web interface that runs in any browser without setup.

She pastes short code snippets from the job and asks why they are slow. According to Anthropic, this initial analysis helps a developer decide between a quick code change and a comprehensive architectural review. The article still values profilers, recommending that they be used together with AI tools.